**After my Inference hooks server rejects a file, does Anthropic hang on to a copy? And is the response format special for files?**

Anthropic doesn't store a denied file, and it doesn't pass that copy to Claude. The format is the usual one. With file checks on, your AI security server receives a file frame and answers with the same verdict body as for a prompt: `{"action": "allow"}` lets the file proceed, and `{"action": "deny"}` refuses that upload.

A deny has a gap to plan for. It might not stop text that the app reads itself and sends with the message, so refusing the upload isn't a guarantee about that text. Inference hooks are available only to Claude Enterprise organizations.